**Q: I keep seeing "Compliance Access Key" and "Analytics API key" for Claude Enterprise. Are those separate products from the Admin API key?**

They are alternate names for an Enterprise Admin API key, the credential a program uses to manage or report on a Claude Enterprise organization. The name follows from the scopes (permissions) on the key:

* A key whose scopes are all Compliance API scopes also goes by Compliance Access Key.
* A key whose sole scope is `read:analytics` also goes by Analytics API key.

So if a tool asks for an Analytics API key, create an Enterprise Admin API key and select just `read:analytics`. You must get access to the Claude Enterprise Analytics API before creating it.